Reapplying the Terraform setup of a customer-held Enterprise Frontier Safeguards (EFS) bucket on Amazon S3 with another `organization_id` or `user_profile_id` would rename the IAM roles, and Anthropic would lose access to the bucket. The file blocks this by halting before it modifies anything, using a precondition on the bucket policy:

```hcl
condition = terraform_data.first_external_id.output == local.external_id
```

The remembered value lives only in Terraform state, with no AWS resource behind it, and was recorded during the first apply by `terraform_data.first_external_id`.